**My understanding is that `/write-query` asks which SQL dialect I use and then doesn't ask again during the session. Correct?**

Correct. The `/write-query` skill in Anthropic's Data Analyst plugin tells Claude to ask for your dialect if it is not already known, and to remember the answer for future queries in the same session. The options it lists are:

- PostgreSQL (including Aurora, RDS, Supabase, Neon)
- Snowflake
- BigQuery (Google Cloud)
- Redshift (Amazon)
- Databricks SQL
- MySQL (including Aurora MySQL, PlanetScale)
- SQL Server (Microsoft)
- DuckDB
- SQLite
- Other, in which case Claude is told to ask for specifics